**Claude for Excel, PowerPoint, Word and Outlook: Release Status and Shared Context**

Anthropic offers four Claude add-ins, each named for the app it works in: Claude for Excel, Claude for PowerPoint, Claude for Word and Claude for Outlook. In a changelog announcement titled "Claude for Excel, PowerPoint, and Word are now generally available," the company put these add-ins at two different stages of release. The Excel, PowerPoint and Word add-ins left beta and became generally available. Claude for Outlook entered public beta in the same announcement, so it was the one add-in of the four that did not reach general availability at that point.

The difference in release stage does not change who can use them. Anthropic opened all four, including the Outlook beta, to both Mac and Windows users on any paid Claude plan.

What links the four add-ins is the conversation itself. According to Anthropic, Claude keeps the context of a conversation as a person moves from one app to another, which means that a single conversation carries across Excel, PowerPoint, Word and Outlook. The company illustrates this with a piece of work that touches every app in turn. A user triages an email in Outlook, drafts the memo in Word, builds the analysis in Excel, and then turns it into a deck in PowerPoint. At none of these steps does the user have to explain the work to Claude again. The example begins in the public beta add-in and continues through the three generally available ones.